Schwab supplies custodial data, and Wealth.com supplies estate and tax status, for the client review prep that Claude assembles in the Claude for Financial Advisors plugin. For portfolio data the named platforms are Orion Connect, Addepar and Envestnet/Tamarac, while Salesforce, Redtail and Wealthbox are the CRMs named for CRM context. The workflow that pulls from these systems, given a household name or email and a timeframe, is Anthropic's `pre-meeting` skill.